**Q: Same folder or a fresh one? Docker Compose install, compromised Claude Enterprise MCP tunnel, banner read "This is a beta tunnel."**

Use a fresh one. With that banner, the replacement tunnel goes in a new directory, because the old `.env` can hold the old token or key.

Moving to a new directory also leaves one task on the old install. Its daily renewal can still run, so remove it as part of the cleanup, before you delete the stored credentials. That rule isn't limited to tunnels with the banner: on Docker Compose, remove the daily renewal unless you reuse the directory. Then follow the Docker Compose setup in the new directory with new tokens and a new certificate authority (CA).